The orchestrator strategy handles work larger than one context window by splitting it into parts, with one subagent per part; one session per part is the other way to split. On Anthropic's internal defect-search benchmark, Claude Opus 5.5 orchestrating Claude Sonnet 5.5 subagents cost about a third less than one Claude Opus 5.5 session per part at default effort, with about the same score. Putting Claude Fable 5.2 in the orchestrator role instead of Claude Opus 5.5 raised cost by 19% and left the score about the same.